Last night Rafael opened Claude Code in his terminal and spent an hour sketching a database migration. This morning he checks the conversation where Claude coordinates his migration tasks, and the terminal work is nowhere to be found.

That is expected. Rafael's coordinating conversation is a Claude Code project (Projects, in public beta), where Claude starts and tracks a thread for each task. A session he starts himself in his terminal or IDE stays outside his projects. He can still bring its work into one, and he can do the same with a cloud session he started himself. For a chat or cloud session the command is **Move to project**, and some sessions' menus show **Continue in project** instead. The project itself is used at claude.ai/code, in the desktop app, or in the Claude mobile app, not in the terminal CLI.